**Q: How do I set a thinking token budget on Claude Fable 5? And can I read its full reasoning?**

Neither is available. Claude Fable 5 and Claude Mythos 5 support adaptive thinking only, and extended thinking budgets are not supported on either model. If your integration fixes a budget for thinking on an older model, that approach doesn't carry over to these two.

Thinking output on Claude Fable 5 and Claude Mythos 5 is also summarized-only, so what you receive is a summary of the model's reasoning. For the trade-off between intelligence, latency, and cost on Claude Fable 5, the primary control is the effort setting, with `high` as the suggested default for most tasks.